Anthropic Skills are the pre-built Agent Skills (folders of instructions, scripts, and resources for Claude) that Anthropic maintains and makes available to all users. A Messages API request identifies them with the `type` value `anthropic` and a short skill ID: `pptx`, `xlsx`, `docx`, or `pdf`. The code execution tool must also be in the request. A Python SDK `container` argument for the PDF Skill:

```python
container={"skills": [{"type": "anthropic", "skill_id": "pdf", "version": "latest"}]}
```